Because state variants and local rules differ, a subpoena's response date, objection date and meet-and-confer date each carry a `[SME VERIFY]` tag in the triage memo of Anthropic's claude-for-legal litigation-legal plugin. The tag asks for confirmation of the rule, its variant and the computation for the particular forum and type of subpoena. The objection date also shows a rule and pinpoint citation, meet-and-confer typically comes before it, and a production date completes the list. All four come from Step 0 rule research in the subpoena-triage skill.